Digital signs in a shopping centre are managed through a small bridge service that accepts one browser command, carries it out, and reports back before anything else can happen. The agent on `claude-opus-4-8` keeps proposing a click, some typing, and a keypress together, and the developer has been discarding the extras.

Dropping calls isn't an option with the browser use tool (`browser_toolset_20260801`): every `tool_use` block needs a matching `tool_result`, or the API rejects the next request. The supported fix is on the request side. Setting `disable_parallel_tool_use` to `true` inside `tool_choice` makes Claude return at most one browser member call per turn, which matches an executor limited to one call per round trip.

The price is more round trips. A click, a `type` call, and a `key` call that could have shared one turn now take three.